Ines maintains a payments client library, and her nightly review agent keeps returning general remarks. What she wants to hear about is any change that would break callers of the library's public functions.

Her agent is the scheduled repository reviewer from the Claude Cookbook, a Python recipe on the Claude Agent SDK published August 26, 2026. It performs one full baseline review on the first run, then resumes that session on every later run to produce a short follow-up. The place to set its focus is the follow-up prompt. Ines rewrites that prompt so the review tracks breaking API changes.

A team with other worries edits the same prompt and points it elsewhere, for example at new dependencies or at TODO debt. Each follow-up starts with the earlier findings and everything the reviewer already read loaded from the resumed session.